The `redacted` content block in Claude Managed Agents (beta) is a placeholder for content withheld by Anthropic model policy. It can appear in the message content of agent events and has no fields besides its type:

```json
{"type": "redacted"}
```

Only content that the platform emits contains this block. A user event that includes one is rejected by the API with a 400 error.